Retry logic for Claude workspace limit changes can simply repeat the failed request. Every entry states an absolute value to set or clear, so repeating one that already landed is safe. That matters because an error after validation can leave the entries ahead of the failing one applied. One caution: if a colleague edited the same limiter types in the meantime, the repeat overwrites that edit. This is how the Rate Limits API's Set Workspace Rate Limits endpoint behaves.